An online retailer runs nightly batch jobs that write product descriptions with Claude. A developer wants an inventory of every message batch, but the script only ever sees the first group of results. List methods in the Claude API are paginated, meaning that results come back one page at a time.

The Anthropic TypeScript SDK removes the need for a hand-written paging loop. When a list method is iterated with `for await ... of`, the SDK fetches more pages automatically as they are needed, and the loop receives items from across all pages.

```typescript
async function fetchAllMessageBatches() {
  const allMessageBatches = [];
  for await (const messageBatch of client.messages.batches.list({ limit: 20 })) {
    allMessageBatches.push(messageBatch);
  }
  return allMessageBatches;
}
```

Even with `limit: 20`, the loop continues past the first page, and the returned array holds the batches from every page. The retailer's script needs no page tracking of its own.